**Default state of plugin sharing in Claude organizations**

Plugin sharing in Claude has different defaults depending on the type of sharing and the organization. Sharing with specific people is on by default for Team plans and for Enterprise organizations that haven't changed the setting. It is off by default for HIPAA-ready organizations. Sharing with groups, which is available on Enterprise plans, is off by default.